A travel agency wants an automated program to open each video call, then step away once the human advisor arrives, with the advisor still able to close the call.

The Video SDK authorization reference in the partner-built Zoom plugin for Claude describes this as the "Bot as Host" pattern, driven by the `role_type` claim in each JWT (JSON Web Token). The bot joins with `role_type: 1`, becomes host and creates the session. The advisor joins with `role_type: 1` and becomes co-host. The bot leaves, and the advisor remains co-host and can end the session. The customer joins with `role_type: 0` as a participant.

```javascript
generateJWT(key, secret, sessionName, 1, 'SessionBot');    // Bot: host
generateJWT(key, secret, sessionName, 1, 'Advisor');       // Advisor: co-host
generateJWT(key, secret, sessionName, 0, 'Customer');      // Customer: participant
```

The reference notes that this pattern avoids race conditions from runtime host assignment.